**Q: Got a 403 from Claude Tag Get Bundle Target. I figured the status code is all there is to go on. Any way to tell which problem it was?**

There is: read the response body. For this beta Claude API endpoint, the specific code is the value of `error.details.error_code`. The status alone can't separate the cases, since all four of the endpoint's specific errors use HTTP 403. Parse the body, follow `error`, then `details`, then `error_code`, and compare the value with `api_key_scope_missing`, `claude_tag_writes_not_enabled`, `compliance_configuration_restricted` and `organization_level_scoped_api_key_required`. General HTTP errors remain possible as well, as with any method.